A developer with no Anthropic account team can take questions about needing Claude Platform user profiles to Anthropic support. Developers who have an account team ask it instead, whether the doubt covers the whole platform or one part of the product. User profiles let Anthropic tell customers' requests apart. One situation calls for a conversation with the account team before any profile is created: when the outside people using your product or service cannot direct or prompt the model. Those people are your end users.